Yusuf manages AWS for a retailer that uses Claude through Amazon Bedrock. He has two requests on his desk: keep one Claude model from ever being used, and shut off another that several teams already call. Hiding them from an app's menu wouldn't stop someone who reaches Bedrock another way.

AWS policies cover both cases, with a different rule for each. To block a model from the start, he denies `bedrock:InvokeModel` with an IAM policy or a service control policy. For the model already in use, he denies all Bedrock actions on that model's ARN, the identifier AWS uses for the resource. These controls apply at the provider, outside apps such as Claude Desktop and Claude Code, which makes them the place for hard limits on model access.